A hiking-guide publisher gives each trail write-up an allowance of five dollars of agent work. Its developer has been adding up costs in a home-made counter and killing runs that pass the line.

The `budget` field on a Claude Managed Agents (beta) session replaces the counter. It is a hard cap, and it is measured against the session's list-priced spend. The format matters: `amount` is a string holding an integer number of cents, and `USD` is the only currency. Five dollars is `"500"`, and $25.00 is `"2500"`.

```json
{
  "agent": "agent_abc123",
  "environment_id": "env_abc123",
  "budget": {
    "type": "limit",
    "max_list_cost": { "amount": "500", "currency": "USD" }
  }
}
```

Writing `"5"` would set the cap at five cents. The budget has to be present when the session is created, because an update can change or remove one but cannot add one.